A postdoc drafting a report on predicted protein binders keeps rewriting the caveats. One version oversells the results, the next hedges everything, and she is unsure which limits a careful reader needs to see.

The binder-gauntlet skill, part of the anthropics/life-sciences repository, supplies the wording. When Claude writes the validation dossier, the markdown report on the checks run on designed binders, the skill tells it to use the limits language in `references/honest-limits.md` "verbatim or close to it". That language makes four points. Co-folding models share training data, so their agreement is correlated evidence. Controls show that the pipeline is not trivially fooled, not that designs bind. Confidence filters raise lab hit rates but do not predict affinity. Developability descriptors are shown against references, not as pass/fail. The skill's stated goal for this part is an honest dossier.